Two version numbers appear in a Zoom App, and they mean different things. A value such as `^0.16.26` in package.json selects the `@zoom/appssdk` NPM package, while `'0.16'` in the configuration call names the SDK API version that the app expects, which assists Zoom in keeping backward compatibility. That second value, which the Zoom plugin's zoom-apps-sdk migration guide says should be the latest supported one, is the `version` parameter of `config()`:

```javascript
await zoomSdk.config({
  capabilities: [...],
  version: '0.16'
});
```